A retailer's data team loads claude.ai chat metadata into a warehouse every hour. Occasionally an entire page of results fails with a 503 error, and the loader skips ahead, leaving a gap that covers many chats.

One cause lies in chat tags, the key and value labels, such as a cost code, that users in eligible Claude Enterprise organizations set on chats outside projects. The Compliance API returns them in a `tags` object. When the API can't read a chat's tags, the request returns a 503 error. On the List chats endpoint, a single chat with unreadable tags fails the whole page of results.

The fix is to retry the same request with backoff, waiting longer between attempts, instead of moving on. The team should apply that handling to Get chat messages too, since that endpoint also returns `tags` and answers unreadable tags with a 503.